A Google Cloud project has both a project ID and a project number, and the Claude API wants the number when data controls are updated. A value such as `123456789012` belongs in the URL, while the project ID does not. In the beta Update Google-Managed Project Data Controls endpoint, `POST /v1/organizations/providers/google/projects/{project_number}/data_controls`, that number fills the string path parameter named `project_number`.